Tomás, a game developer, asks Claude in his Claude Code session to start a second session in an Anthropic-hosted environment so a long refactor can run in parallel. Claude reports an error that contains both `nothing was done` and `behind your organization's agent proxy`.

His studio runs sessions behind the self-hosted Agent Proxy. When an error carries both of those phrases, Anthropic refused Claude's call to one of the built-in session tools, and trying to start a session in an Anthropic-hosted environment is one example of a call that gets refused. To get a session in another environment, Tomás starts it himself at claude.ai/code instead of asking Claude to start it from inside the proxied session.